**Q: Checking my math on a rental in the desk_agent eval from anthropics/claude-cookbooks. May 3 to May 10 comes out to 7 payable days, not 8?**

Seven is correct, and step 9.7 of the fictional Acme Insurance manual uses exactly those dates as its example of calendar-day counting. Make sure the endpoints are the right ones, though. The count starts at the later of rental pickup and delivery to the shop, and it ends at the earlier of rental return and repair completion or settlement. The daily rate is the lower of the billed rate and the daily limit, and the resulting total is capped at the aggregate limit. None of this is paid unless the policy carries a rental endorsement, which counts only if it took effect on or before the date of loss.